EvenUp, the Claude-based AI platform for personal injury firms, was described as "a huge stress relief" by a paralegal at an Ohio personal injury firm quoted in Anthropic's case study. The paralegal had been doing medical billing spreadsheets for over 25 years and was initially reluctant to hand over control, but said the firm's growth no longer left the time they used to have. Of EvenUp, the paralegal said: "It helps us move cases faster, benefits the client, and supports the whole firm."